**A short update reset settings it never mentioned**

Delegation settings that fall back to their defaults after a partial update point to a replacement of the entire `multiagent` block. The Claude Managed Agents beta replaces the block whenever one specific type, `coordinator`, is involved, either in what was stored or in what was sent. As an example, a `multiagent_20261001` update applied to an agent whose stored block is `coordinator` inherits none of the stored values. Such a request should spell out every setting that needs a non-default value.